A developer of a museum audio-guide app plans to run a failure drill on every commit and tick off "broken JSON" and "broken tool call" as tested. The drill sends Claude this impossible schema through structured outputs on the Claude API, on a model later than Claude 5.5 that returns `schema_enforcement_failed`, with `max_tokens` of at least 1,024:

```json
{
  "type": "object",
  "properties": {
    "next": { "$ref": "#" }
  },
  "required": ["next"],
  "additionalProperties": false
}
```

The drill proves less than planned. With or without streaming, `content` in the result holds only thinking or is empty. It exercises the stop-reason check, but it doesn't cover JSON that is cut short, and it doesn't cover strict tool calls, so those two boxes stay unticked.

Each run is also billed like any other request, which matters when it fires on every commit. Recursive schemas aren't supported, so this one is for the test only.